**Q: I run Claude Code fullscreen on Linux. How does copying work there, and can I middle-click paste? Unrelated, but some of my claude.ai connectors seem to be missing from `/mcp`.**

Both trace back to Claude Code 2.1.161. In fullscreen mode on Linux, the clipboard now uses `wl-copy`, `xclip` or `xsel` when one is available. It copies to both the clipboard and the PRIMARY selection, and the PRIMARY copy is what supports middle-click paste.

As for the connectors, the same version made `/mcp` collapse any claude.ai connectors you have never signed in to. They sit behind a row labeled "Show unused connectors", so look there for the ones that seem to be missing.